**A report that outlasts the Slack thread's session**

Every Friday, Joanna pastes a long campaign summary into her marketing team's Slack channel, where the tables come out mangled. She wants a proper page that colleagues can still open next week.

With Claude Tag, Claude working in Slack channels, she can ask Claude in a thread to publish the summary as an artifact. An artifact is a web page hosted on claude.ai, and Claude posts its link in the thread. Each thread runs in its own sandbox, but the page stays available after that sandbox is released.

Access follows the channel the page came from: anyone with access to that Slack channel can open it. In a public channel, that covers everyone in the workspace, so the channel Joanna asks in sets the audience. Claude doesn't publish artifacts in a channel set to **Channel only** while a Slack guest is in it.